Reasoning can cost more than the prompt and the reply combined on a Claude API call. In one worked case, 3,000 thinking tokens come to $0.06 as output, against $0.008 for 2,000 prompt tokens billed as input and $0.01 for a 500-token answer billed as output. When the conversation continues, prompt, answer and those 3,000 thinking tokens are all input for the next turn. These USD figures use Claude Opus 5.5, which charges $20 per million output tokens and $4 per million input tokens.